**`claude auth logout` after the browser sign-in switch is turned off**

`claude auth logout`, run by the developer in their terminal, deletes Claude Code's stored sign-in:

```
claude auth logout
```

It matters after an administrator turns off **Allow Claude Code to sign in with the browser instead of the Entra broker**. The switch-off behavior applies again the next time each developer starts Claude Code, but turning the switch off revokes nothing, and the stored sign-in stays on the computer.